The `connected`, `history` and `assistant_message` types are messages that the server of Simple Chat App, a Claude Agent SDK demo in the GitHub repository anthropics/claude-agent-sdk-demos, sends to the client over its WebSocket at `ws://localhost:3001/ws`:

```
{ type: "connected" }
{ type: "history", messages: [...] }
{ type: "assistant_message", content: string }
```

`connected` means the connection is established. `history` delivers the chat history in a `messages` array. `assistant_message` carries the AI response as a `content` string.